The instrument-data-to-allotrope skill in Anthropic's Bio-Research plugin attempts to identify the instrument type from a file's contents. For the Beckman Coulter Vi-CELL BLU, it looks for the column headers "Sample ID", "Viable cells (x10^6 cells/mL)" and "Viability (%)" in a CSV with a specific column order. For the Vi-CELL XR, the headers are "Sample", "Total cells/ml" and "Viable cells/ml", and multiple export formats are supported.